**Q: More is better, surely? I was going to launch ten Claude Code sessions tomorrow morning and let them rip.**

Start smaller. Two or three parallel Claude Code sessions, each a full instance on its own task in its own Git worktree, is a sensible starting point. The practical ceiling is how many streams of work one person can review properly, and you are the one steering and reviewing all of them. Ten sessions produce ten streams of changes, and each still needs a proper review from you. Begin with two or three, check whether your reviews are keeping pace, and add sessions only while review is keeping up. When it starts to fall behind, stop adding.